A speaker has been appointed to represent the community of anthropics/claude-code-playground, the Anthropic DevRel team's GitHub repository of Claude Code setups, skills and demos, at an in-person meetup. She wonders whether the repository's behavior rules stop applying once she is away from GitHub. They do not. The scope of its Code of Conduct has two parts: it applies within all community spaces, and it also applies when an individual is officially representing the community in public spaces. The document gives three examples of such representation: using an official e-mail address, posting via an official social media account, and acting as an appointed representative at an online or offline event. Her talk matches the third example, so the Code of Conduct covers her conduct as the community's representative there.